**iq_conversation:read and iq_conversation:read:admin**

`iq_conversation:read` ("View your conversations information") and `iq_conversation:read:admin` ("View all conversations information") are Zoom IQ classic OAuth scopes with matching API lists. The Zoom plugin's scopes reference in anthropics/knowledge-work-plugins names List conversations, Get conversation information, Get conversation interactions, Get conversation content analysis and List scheduled meetings under each. All but List scheduled meetings also appear in a version marked [Deprecated].